A senior reviewer at an advisory firm wonders what kind of tasks her peers elsewhere hand to an AI model first, and whether her own role would shrink. Anthropic's guide "Claude for the financial industry" describes the work that financial services teams tend to bring to Claude first, and it has three traits. It is output-heavy, meaning spreadsheets, presentations and documents. It follows a standard shape. It also gets reviewed by a senior person before it ships.

Her review step is therefore part of the pattern. As Anthropic puts it, for example, Claude takes on the drafting so reviewers can focus on the work that requires judgment. To find a first task, she can go through her team's weekly output and mark each item that is a spreadsheet, presentation or document, has a set format and already passes across her desk.